`OfBashTool20250124` and `OfTextEditor20250728` are `ToolUnionParam` fields in the Anthropic Go SDK whose names differ from the structs they hold. The first takes a `ToolBash20250124Param`, and the second takes a `ToolTextEditor20250728Param`. By contrast, `OfWebSearchTool20260318` and `OfCodeExecutionTool20260120` repeat their struct names, `WebSearchTool20260318Param` and `CodeExecutionTool20260120Param`, with `Of` added and `Param` dropped.

```go
Tools: []anthropic.ToolUnionParam{
    {OfBashTool20250124: &anthropic.ToolBash20250124Param{}},
    {OfTextEditor20250728: &anthropic.ToolTextEditor20250728Param{}},
    {OfWebSearchTool20260318: &anthropic.WebSearchTool20260318Param{}},
    {OfCodeExecutionTool20260120: &anthropic.CodeExecutionTool20260120Param{}},
},
```